**`?`, `{` and `}` in Claude Code's transcript viewer**

`?` toggles the keyboard shortcut help panel while Claude Code's transcript viewer is open. `{` jumps to the previous user prompt and `}` jumps to the next one, in the manner of vim paragraph motion. All of these keys require fullscreen rendering. The viewer itself is toggled with `Ctrl+O`, and `/tui` run with no argument reports the active renderer.